Devin turned on token reuse between turns for his legal research agent and assumed the giant case file it loads would stop weighing on the conversation. His dashboard still shows every request carrying the full file.

Prompt caching on the Claude API reuses tokens on later turns instead of reprocessing them, but it does not shrink the context window. Cached tokens are still in context. The Claude Cookbook's unmanaged agent-loop example (August 9, 2026) showed this: a ledger of about 135K tokens was written to cache once, on turn 2, yet every later turn still read about 148K to 153K tokens from cache. To get the file out of the window, Devin needs context editing, a beta feature whose `clear_tool_uses` edit removes older tool results. He should set its trigger high, because each clear invalidates the prompt cache from the edited point forward.